# Questions and Answers: Networking and Packages in `anthropic_beta_environments`

The `anthropic_beta_environments` data source of the Anthropic Terraform provider reports, in read-only attributes, how each Anthropic Cloud environment handles network access and package installation.

**Which network policy types can appear?**
There are two under `items.config.cloud.networking`, named `unrestricted` and `limited`.

**What settings does each type expose?**
The `unrestricted` schema lists no attributes. The `limited` schema has three: `allow_mcp_servers`, `allow_package_managers` and `allowed_hosts`.

**Under a `limited` policy, where are reachable domains listed?**
They are in `allowed_hosts`, a List of String specifying domains the container can reach.

**Can a limited environment reach a registry like npm or PyPI if it is missing from that list?**
The Boolean `allow_package_managers` covers that case. It permits outbound access to public package registries (PyPI, npm, etc.) beyond those listed in `allowed_hosts`.

**What about MCP servers?**
A separate Boolean, `allow_mcp_servers`, permits outbound access to MCP server endpoints configured on the agent, again beyond the entries in `allowed_hosts`.

**Where does the data source show which packages get installed?**
That information is in `items.config.cloud.packages`, organized by package manager. Ubuntu/Debian packages are under `apt`, Rust packages under `cargo`, Ruby packages under `gem`, Go packages under `go`, Node.js packages under `npm` and Python packages under `pip`. Each of the six is a List of String.

**What does the `type` attribute in `packages` hold?**
It is a string for the package configuration type, and "packages" is its only available value.